An unset `effort` (`Effort` in the C# and Go SDKs) means `medium` on Claude Opus 5.5, whereas Claude Opus 5 and earlier Opus models treat it as `high` in the Messages API. Effort controls token spending, so upgrading such a request to Claude Opus 5.5 runs it one level lower. `medium` is also the advised start. From there, try several of the five levels on your own tasks instead of reusing the older model's value.